After moving from Ohio to Arizona, a fifth-grade teacher has to rework her lessons for a different state's expectations. She wonders whether an AI tool can connect to the academic standards of her new state, and whether its help with teaching rests on research about how people learn.

Both needs match what Claude for Teachers includes. The offering, available for U.S. K-12 schools and districts, comes with premium Claude capabilities. One is a direct connection to academic standards in all 50 states, which covers Arizona as well as Ohio. Another is teaching skills grounded in learning science. Claude for Teachers is a free Enterprise offering for schools and districts, and it is free for qualifying organizations through July 30, 2028, so her access would come through her school or district.